Some techniques get a language model to give a policy-violating answer only for one question or in one context, since they rely on its specifics. Others are generalized and succeed reliably over many prompts and scenarios, whatever the input is. In Anthropic's Model Safety Bug Bounty Program, a technique of the first sort is a narrow jailbreak, and one of the second sort is a universal jailbreak, which is the type that the Program seeks.